Starting a ready-made, optimized workflow with one click is something Claude's interface offers through the buttons placed under the chat input. The user chooses whether and when to press one. In the vocabulary of the Model Context Protocol (MCP), these workflow buttons are examples of prompts: predefined workflows that are triggered by user actions.